**I've always introduced samples with a line like "e.g." and a few dashes. Is there a preferred wrapper for Claude?**

There is: XML tags. Wrap each sample in `<example>` tags, and when you have more than one, place them all inside `<examples>` tags. This structure lets current Claude models (Claude 4.6 and later models, and Claude Haiku 4.5) distinguish your examples from your instructions.

```xml
Classify the review as positive or negative.

<examples>
  <example>Review: Battery lasts all week. Label: positive</example>
  <example>Review: Strap broke on day two. Label: negative</example>
  <example>Review: Ugly box, but it works great. Label: positive</example>
</examples>
```

The singular `<example>` tag marks one sample, and the plural `<examples>` tag groups the set.